To learn whether BlackRock Advisor Center can be used in a review, Claude is not supposed to guess at tool names beginning `mcp__blackrock__*`. It should find the tools in its own tool list or with a `ToolSearch` on the name. Calling `ListConnectors` is reserved for explaining why something is missing, and the value to read is `enabledInChat`, not `connected`. These detection rules appear in the model-mapping step (Step 3) of the portfolio-rebalance-review skill, which ships in Anthropic's Claude for Financial Advisors plugin.